Ingrid maintains agents for an online bookshop. She wants to know which sessions are connected to one particular memory store, and her workaround is to loop over every session and compare IDs by hand. With Claude Managed Agents on Amazon Bedrock (beta), a memory store is one kind of resource that can be attached to a session, and its ID begins with `memstore_`. The List Sessions endpoint filters on it directly. The `memory_store_id` query parameter returns sessions whose resources contain a `memory_store` with the given ID:

```
GET /anthropic/v1/sessions?memory_store_id=memstore_01Wf3kQ8tZxB2mVr7HcJ4aNd
```

Ingrid passes the memory store's own ID here. That value differs from the `sesrsc_...` identifier, which names the resource entry on a session.